**Timeline: how the Rowan team at Rocket Money grew its output**

Rowan is Rocket Money's financial agent, built on Claude and reached by text message.

**Before Rocket Money.** Aaron Dignan, VP of Product & AI, and Chase Adams, VP of AI Engineering, spent years building an AI automation platform together. That work meant writing integrations for every major model and developing a feel for how each one behaved.

**Model selection.** The two ran internal tests across models for Rowan. Claude's approach to agentic engineering kept delivering the highest quality output and reliability in those tests, and for Adams the moment it clicked was Opus 4.5, which could finish complex tasks in a single pass.

**December 2025.** The team's monthly code commits stood at 11.

**March 24.** Rowan's product manager made her first commit.

**Within three months of that commit.** She ranked ninth out of 76 pull request (PR) authors across the entire Rocket Money repository.

**July 2026.** Monthly commits reached 128, an 11x increase in seven months. Much of the growth came from widening who writes code, as the product manager's ranking illustrates.

**The team behind the numbers.** About 23 people work on Rowan, and 10 of them are engineers. They write the code with Claude Code, using primarily Opus, with Fable in the mix as well. That velocity lets the group own and improve many specialized subagents at once, each built to do one thing, and it has given the team capacity to expand what Rowan can do.